The prefix check is a test that the Claude API applies to thinking blocks sent back in a request. It determines whether anything located before a thinking block has changed since the model produced that block. Three parts of the request fall under it: the `system` prompt, the `tools`, and every earlier message. On Claude Fable 5.2 and Claude Mythos 5.2, failing it yields a 400 error.